Redaction of memory versions is half of the remedy for a secret written to a Claude Managed Agents memory store (public beta). The other half is deleting the memory, the text file that holds the secret. Both are called for: each mutation of a memory produces an immutable version (`memver_...`), so the affected versions are redacted in addition to the delete. Credentials should be kept in vault `environment_variable` credentials and out of memory stores altogether.